**Which stream event reports dropped thinking**

Code that streams from the Claude API and tracks dropped or invalid thinking blocks has two events to watch. Ordinarily, the report sits in the opening `message_start` event, within its `message`. If a fallback happens partway through the stream, the authoritative version comes in the last `message_delta` event. In both places the report is the `input_transformations` array, which responses from thinking-capable models like `claude-sonnet-5-6` include when the request has the beta header `thinking-binding-controls-2026-08-01`.